**`storage_not_ready`** is the code on a 503 error that Messages API requests can return on Claude Platform while a workspace is switching to customer-owned storage under Enterprise Frontier Safeguards (EFS, in beta). If you get it, try again in a minute. When a workspace with no bucket starts to use your Amazon S3 bucket, the change usually takes effect within 10 minutes, but it can take longer.